**Three cases that call for deleting thinking blocks yourself**

Editing earlier turns of a Claude API conversation invalidates the preserved `thinking` blocks that follow the edit. In three situations the application should delete those blocks itself. One: the request has no way to carry the drop setting. Two: thinking is turned off. Three: the edit took out injected text, personal data or a secret, and the related thinking would otherwise stay in the saved conversation. That last case exists because the beta option `prefix_mismatch_behavior: "drop_block"` leaves invalid thinking sitting in stored history.